**How on-demand runs, pauses and resumes of agent deployments are logged**

When an agent deployment on the API platform is run on demand, Anthropic's Compliance API activity feed records `platform_agent_deployment_run_triggered`. Pausing a deployment produces `platform_agent_deployment_paused`, and resuming it is logged under the name `platform_agent_deployment_unpaused`. The remaining events are creation, update, archiving and deletion, which map to `platform_agent_deployment_created`, `platform_agent_deployment_updated`, `platform_agent_deployment_archived` and `platform_agent_deployment_deleted`. This request lists the on-demand runs:

```
GET /v1/compliance/activities?activity_types[]=platform_agent_deployment_run_triggered
```